**Q: After I mark up a concept map from the Playground plugin, what does the prompt that I copy out say?**

The playground skill's concept-map template (anthropics/claude-plugins-official) makes it a targeted learning request shaped by your knowledge markings. It names the codebase or domain, lists your known, fuzzy and unknown nodes, and states the edges in natural language, following this pattern:

> "I'm learning [CODEBASE/DOMAIN]. I already understand: [know nodes]. I'm fuzzy on: [fuzzy nodes]. I have no idea about: [unknown nodes]. Here are the relationships I want to understand: [edge list in natural language]. Please explain the fuzzy and unknown concepts, focusing on these relationships. Build on what I already know. Use concrete code references."

The closing sentences ask for an explanation centered on those relationships, built on your existing knowledge, with concrete code references.